An scvi-tools model has to be told where the raw counts are and, when there are batches, which column of `adata.obs` identifies them. The argument `layer="counts"` does the first and `batch_key="batch"` does the second. Both are passed to the function that registers data for the model, `setup_anndata()`, whose simplest form in the scvi-tools skill of Anthropic's Bio-Research plugin is:

```python
scvi.model.SCVI.setup_anndata(
    adata,
    layer="counts"
)
```